Cross-functional meetings, status reports and ticket backlogs make up the alignment half of product management, and craft makes up the other half, in the view of Claude Managed Agents product manager Jess Yan. By her account in "Product development in the agentic era," alignment took most of her working week for years. She credits Claude with changing that balance: it helps her pressure test ideas, automate workflows and get unstuck, which leaves real time for craft alongside her users and her team.